Before his engineering team moves Claude Desktop from a cloud provider to Claude Enterprise, Dmitri, a systems administrator, has two fears. One is that the move could overwrite or wipe the old data if something goes wrong halfway. The other is that an eager user could set it off early, before he is ready.

Neither fear matches how the migration works. The app on the cloud provider is called Claude (third-party), and the migration never changes or deletes its data. Nothing migrates until the administrator turns the migration on, so Dmitri controls when it starts. Once he has turned it on through the configuration change, each user's work migrates when that user signs in to Claude Enterprise on the same computer, and the Claude (third-party) data remains as it was.